`signature-verification.md` is a reference file in the webhooks skill of the Zoom plugin, a partner-built Claude plugin in the anthropics/knowledge-work-plugins GitHub repository. Its path is `partner-built/zoom-plugin/skills/webhooks/references/signature-verification.md`. The file is only a pointer. Under the heading "Signature Verification", it states that the content lives in `verification.md`, which covers URL validation and request signature verification, and it gives this link:

```markdown
- See: [verification.md](verification.md)
```